**Audit walkthrough: reconciling one Claude Managed Agents session**

An engineer wants to verify a $0.428 USD charge at Anthropic's listed rates. The agent runs Claude Opus 5.6, and the session existed for three hours.

**Agent settings first.** Two fields would change token prices. `model.speed` set to `"fast"` brings fast mode premium pricing. `model.inference_geo` pinned to `"us"` bills the tokens of every session on that agent at 1.1x standard rates, matching the multiplier for US-only inference on the Messages API. This agent uses neither setting, so standard rates hold.

**Then the time.** The session spent 60 minutes `running`, 115 minutes `idle` while it waited for messages and one tool confirmation, and 5 minutes `rescheduling`, and it then became `terminated`. Only `running` time is metered, to the millisecond, at $0.08 per session-hour. Runtime is therefore $0.08 and not the $0.24 that three hours would suggest. This session had no async tools. With them, it would have stayed `running`, and billable, while other work continued during the wait for an answer to a tool call.

**Finally the tokens.**

| Item | Calculation | Cost |
| --- | --- | --- |
| Uncached input | 10,000 × $4 / 1,000,000 | $0.04 |
| Cache reads | 40,000 × $4 × 0.05 / 1,000,000 | $0.008 |
| Output | 15,000 × $20 / 1,000,000 | $0.30 |

Tokens come to $0.348, and runtime brings the sum to $0.428. Uncached, the 50,000 input tokens would have cost $0.20 instead of $0.048. The 0.05 multiplier belongs to Claude Opus 5.6 and must be looked up again for another model.